**Design note: an agent service's upgrade to `anthropic` Python SDK 1.x**

The service runs tools through the beta helper `client.beta.messages.tool_runner()` and keeps its own `messages` list in a loop around it. Four decisions came out of the move from 0.x.

**Compaction moves to the API.** Client-side compaction through `compaction_control` is unavailable in 1.x. The service opts into the server-side replacement, a beta feature enabled with `compact-2026-01-12` and configured as a `compact_20260112` edit in `context_management`.

**The threshold rises.** The 0.x configuration was `compaction_control={"enabled": True, "context_token_threshold": 40_000}`. That number would normally be copied into the trigger's `value`, but the API's smallest permitted trigger is 50,000 input tokens. The service therefore uses 50,000 and records the change in its upgrade notes.

```python
runner = client.beta.messages.tool_runner(
    ...,
    betas=["compact-2026-01-12"],
    context_management={"edits": [{"type": "compact_20260112", "trigger": {"type": "input_tokens", "value": 50_000}}]},
)
```

**History is stored whole.** Because the service rebuilds `messages` itself, its loop appends all of `message.content` for each response. Compaction blocks are part of that content and are not filtered out.

**A constant is renamed.** The service referenced `anthropic.lib.tools.agent_toolset.READ_MAX_BYTES`. In 1.x that name is `anthropic.lib.tools.agent_toolset.DEFAULT_MAX_FILE_BYTES`. This is purely a change of name, applied to the import and to each use, with no effect on the surrounding logic.